`web_search` and `web_fetch` are the names of two server-side tools in the Claude API. The first lets Claude search the web, and the second lets it retrieve page content. Server-side means that the developer executes nothing on the client, unlike user-defined tools, whose calls the application has to run itself. Including the tool definitions in the request is the developer's whole job. Claude then handles the queries, the fetching and the processing of results automatically.